"Where do I type nine o'clock?" Tomás, a freelance developer, is adapting the email-agent demo from anthropics/claude-agent-sdk-demos for a property manager who wants a morning briefing. He searches the listener's settings for a time field and finds only `id`, `name`, `description`, `enabled` and `event`.

No time field is missing. In this demo, a listener is a TypeScript file exporting `config` (a `ListenerConfig`) and `handler`. A `scheduled_time` listener declares only that it is time-based, and the cron schedule is handled by the scheduler implementation. The "Daily Morning Summary" example leaves the timing out of its config and records it in a comment:

```typescript
export const config: ListenerConfig = {
  id: "daily_summary",
  name: "Daily Morning Summary",
  enabled: true,
  event: "scheduled_time"
};

// Schedule this with cron: "0 9 * * *" in scheduler configuration
```

Tomás puts `"0 9 * * *"` in the scheduler configuration and leaves the listener's config as it is.